Since Tuesday, calls from Noor's Claude Code sessions to a package mirror behave differently, although her code has not changed. She suspects that someone added a new network policy and wants evidence before she files a ticket.

What she is looking for is an agent proxy rule, which decides what happens to a session's outbound requests that match it. Anthropic's Compliance API logs a new rule as `ccr_agent_proxy_rule_created`:

```
GET /v1/compliance/activities?activity_types[]=ccr_agent_proxy_rule_created
```

Two identifiers anchor each result. `rule_id` is the rule that was created, for example `"apr_01HX..."`, and `profile_id` is the agent proxy profile it belongs to, for example `"capp_01HX..."`. A page can hold fewer than `limit` activities while `has_more` is `true`, so whoever runs the query for Noor should keep paging until `has_more` is `false`.